**Q: Can Claude look up a coworker's contact details, or tell me which Teams teams and channels I'm in? We're on the default Microsoft 365 connector setup.**

Those abilities come from three read permissions outside the defaults. An administrator selects them under **Access** on the Microsoft 365 card of the Claude for Government Config page, and each must also be added and approved on the Microsoft Entra app registration.

- `People.Read` lets Claude search for people by name or email address. On Claude Desktop 19.9903.0 or later, it also lets Claude see their contact details.
- `Team.ReadBasic.All` lets Claude list the member's teams in Microsoft Teams.
- `Channel.ReadBasic.All` lets Claude list the channels in the member's teams.

For contact details, check both the permission and the Claude Desktop version.